### Which number drives runtime pricing?

*I understand tokens, but Claude Managed Agents also charges for running time. What figure is that based on, and do simultaneous subagents each add to it?*

Runtime cost is priced on `active_seconds`, reported in the `session.usage` event. Time during which several threads run concurrently is counted once in that figure. If two threads are both active over the same 30 seconds, that stretch contributes 30 seconds to the session's `active_seconds`, not 60. Each thread's own `usage` also has a per-thread `active_seconds`, but when you want the basis for runtime cost, take the session-level value. The session object's `usage` field holds the same totals as the event.